Deciding which errors to tackle first is helped by ranking issues by severity and putting a measure on their user impact. Working out why they happen is helped by automatic pattern detection across error types and by root cause investigation that ends in actionable fix suggestions. The claude.com marketplace listing for the Sentry plugin, a Claude Code plugin, attributes all four of these capabilities to it.